**Q: I've finished tweaking my questions with edit-survey in Jotform's Survey Builder plugin for Claude. I assume I publish the survey from there too, and close it there later?**

Publishing and closing both belong to `share-survey` instead. In Jotform's Survey Builder plugin for Claude, `edit-survey` covers changes to survey questions, order or design, and its description points users to `share-survey` for publishing or closing. The role of `share-survey` has two parts: it shares the checked respondent link, and it manages survey collection, including publication. After the edits are done, move to `share-survey` to publish the survey and share its link, and return to it when the survey should be closed.